**Which type tells me how a spend limit increase request got settled in the Claude API, and what variants do I need to handle?**

That is `BetaSpendLimitIncreaseRequestResolution`, from the Claude API's beta organization Spend Limit Increase Requests resource. It describes how a request was resolved and has two variants:

```
BetaSpendLimitIncreaseRequestResolution = BetaSpendLimitIncreaseRequestDecisionResolution or BetaSpendLimitIncreaseRequestAutoApprovalResolution
```

The two variants go with the two kinds of resolution. A request approved automatically under the organization's auto-approval setting is resolved as `auto_approval`, and every other resolution is a `decision`. This type covers how the request was resolved; who approved or denied it is described by another type, `BetaSpendLimitIncreaseRequestResolvedBy`.